**A working tunnel with a different token on disk**

After a failed connect token switch on Docker Compose, a Claude Enterprise MCP tunnel still works, because the original tunnel client continues serving even though the second client failed. The risk is hidden: the switch overwrote the stored token, and a restart would make the original client load that stored value. If a fix has to wait, store the old token again so that a restart finds it in `data/connect-token`, inside the install's deployment directory.